**I'm filling in the `.env` file for a Zoom Realtime Media Streams server. All the values come from the App Credentials page, right?**

Only two of the three do. The RTMS (Realtime Media Streams) quickstart in the partner-built Zoom plugin for Claude uses three environment variables. `ZOOM_CLIENT_ID` and `ZOOM_CLIENT_SECRET` come from your app's App Credentials. `ZOOM_SECRET_TOKEN` is different: it is the webhook token, and you find it under Feature → Webhook.

```bash
# .env file
ZOOM_CLIENT_ID=your_client_id          # From App Credentials
ZOOM_CLIENT_SECRET=your_client_secret  # From App Credentials
ZOOM_SECRET_TOKEN=your_webhook_token   # From Feature → Webhook
```